**Quick check from someone who has written a lot of shell: the complete settings parser in plugin-dev strips quotes from every field it reads, correct?**

Only from one. The complete example in `parsing-techniques.md`, part of the plugin-settings skill in Anthropic's plugin-dev toolkit for Claude Code, adds a quote-stripping step just for the string field `mode`. That extra `sed 's/^"\(.*\)"$/\1/'` removes surrounding double quotes. The boolean `enabled` and the numeric `max_size` are extracted without it:

```bash
ENABLED=$(echo "$FRONTMATTER" | grep '^enabled:' | sed 's/enabled: *//')
MODE=$(echo "$FRONTMATTER" | grep '^mode:' | sed 's/mode: *//' | sed 's/^"\(.*\)"$/\1/')
MAX_SIZE=$(echo "$FRONTMATTER" | grep '^max_size:' | sed 's/max_size: *//')
```

Here `$FRONTMATTER` holds the YAML block already extracted from the `.claude/my-plugin.local.md` settings file.